**Is there a way to manage my Flipsnack flipbooks from Claude, and can anyone on my team set it up?**

Yes, there is a way, but not everyone will qualify. The Claude marketplace lists a Flipsnack connector that works with the flipbook collections in your Flipsnack account. From Claude, you can find collections, create them, update them, share them, embed them and get analytics for them. The listing sets two conditions on access: you need admin access to a Flipsnack workspace, and that workspace must be on a paid plan. A teammate without admin access, or an admin of a workspace that is not on a paid plan, does not meet the requirement.